**Q: Writing a switch statement over Claude's content block types. Which cases cover reasoning, and can I discard them once the turn is over?**

Two cases cover it: `thinking` and `redacted_thinking` (redacted thinking blocks). Claude API responses use both types to return thinking, and neither should be discarded, because your application sends them back in later requests.

Keep the blocks as they arrived. If one is edited, reordered, or dropped from a run of blocks, the API answers with a 400 `invalid_request_error`:

```text
messages.{i}.content.{j}: `thinking` or `redacted_thinking` blocks in the latest assistant message cannot be modified. These blocks must remain as they were in the original response.
```

Although the message says `latest`, the offending block can be in any assistant turn. A `thinking` block with no text is still valid if it has a signature, so return that too.